`response.content.find` with a type guard extracts the reply text from a beta response in the Claude TypeScript SDK. This matters with compaction, the beta that summarizes earlier context server-side on Fable / Mythos 5/5.1/5.2, Opus 4.6+ and Sonnet 4.6+, since the content may also hold a `compaction` block. The guard selects by `type`, and the last line falls back to an empty string when no text block is found.

```typescript
const textBlock = response.content.find(
  (b): b is Anthropic.Beta.BetaTextBlock => b.type === "text",
);
return textBlock?.text ?? "";
```